**Should a saved `/model` pick survive the next launch?**

Suppose a variable names `sonnet`, you save `opus` with `/model` in Claude Code, and you launch again. Which model you land on depends on the variable. If every launch should go back to `sonnet` regardless of the saved pick, put the value in `ANTHROPIC_MODEL`. If the saved `opus` should win from then on, use `ANTHROPIC_DEFAULT_MODEL`, available in v2.1.236 or later.